**In the response for my Bedrock agent, how do toolsets appear, and how do I tell which MCP server a toolset belongs to?**

Match on the server name. In the example response of Create Agent for Managed Agents on Amazon Bedrock (beta), the `mcp_toolset` entry in `tools` has an `mcp_server_name` that equals the `name` of an `aws_agentcore_gateway` entry in `mcp_servers`, which is `example-mcp` in both places:

```json
{
  "configs": [],
  "default_config": {
    "enabled": true,
    "permission_policy": {"type": "always_ask"}
  },
  "mcp_server_name": "example-mcp",
  "type": "mcp_toolset"
}
```

The built-in toolset, `agent_toolset_20260401`, comes back the same way, with a `configs` array and a filled-in `default_config` made of `enabled` and `permission_policy`. An `aws_agentcore_gateway` entry is an MCP server connection through an Amazon Bedrock AgentCore gateway, and it also carries a `gateway_arn`.